**Q: So did Brex basically bolt some Claude features onto its existing expense screens?**

No, Brex decided to rebuild its platform with AI at the core. In Anthropic's customer case study, Tim Foster, Engineering Manager at Brex, said the team had "spent the past several months fundamentally reimagining the entire spend management stack." Instead of making incremental improvements, they looked at every touchpoint: the employee submitting expenses, the manager approving them, the finance team auditing them and overall process optimization. Foster said the team asked how to rebuild each experience "from the ground up with AI at the core, rather than simply adding AI features to our existing workflows." Claude in Amazon Bedrock powers several key capabilities in the rebuilt platform.